# Worked example: one tool swap, two accounts, two models

A team runs a Messages API assistant that edits its tool list halfway through a conversation and then resends the earlier turns, including thinking blocks, the encrypted reasoning Claude returned. The team has two API accounts. Account A was created in July 2026, and Account B was created in September 2026. What happens under preserved thinking, the check that a thinking block returns with the context that produced it?

| Model | Account A | Account B |
| --- | --- | --- |
| Claude Sonnet 5.5 | Doesn't apply | Applies |
| Claude Mythos 5.2 | Applies | Applies |

**Claude Sonnet 5.5.** This model is grouped with Claude Fable 5.1, Claude Opus 5.5 and Claude Haiku 5.5, where only new accounts are affected. The cutoff is August 31, 2026 (00:00 UTC). Account A predates it and is outside the rule. Account B was created after it and can no longer edit the messages, tools or system prompt around a thinking block during a multi-turn conversation.

**Claude Mythos 5.2.** Creation date makes no difference here, nor on Claude Fable 5.2. Both accounts are covered.

**Outcome.** In the three cells marked "Applies", the tools preceding a prior thinking block have been modified, so the API returns an error by default. A modified system prompt or modified messages would produce the same result.

**Fix.** The team adopts mid-conversation tool changes (beta), which lets it add or remove tools during a conversation while the earlier turns stay unedited. Availability on Amazon Bedrock, Google Cloud Vertex AI and Microsoft Foundry needs a separate check.